# Why conversation history must stay stable on Claude Sonnet 5.6

Multi-turn applications resend earlier turns with each Messages API request. On Claude Sonnet 5.6 those turns can include `thinking` blocks, even for an application that ran Claude Sonnet 5.5 with thinking off. A response may begin with such blocks, the thinking counts toward `max_tokens` (`maxTokens` in Java and PHP, `MaxTokens` in C# and Go), and progress updates between tool calls are returned empty by default. None of these three changes raises an API error, yet each can break code written on the assumption that there is no thinking.

The blocks matter again on the next request. Whenever one is sent back, the API confirms that three things preceding it have not changed: the system prompt, the tools, and the messages. Failing that test on Claude Sonnet 5.6 yields, by default, a 400 error described as "bound to a different conversation." Claude Sonnet 5.5 might let the same request through, so a team should look for code that edits earlier turns before it switches models.

Some causes are deliberate edits, such as rewriting an old user message or revising the system prompt partway through. Others are easier to miss. A cleanup routine that discards blank content may remove an empty thinking block, and that omission can fail the check. Empty blocks should remain in the history.

A cause can also sit outside the application. With the MCP connector, tools come from MCP servers, and a change in a server's tool list can fail the check even though no application code was touched. That is one of two MCP risks in this migration. The other is unrelated to history: Claude Sonnet 5.6 returns a 400 error for some server names that Claude Sonnet 5.5 accepts.